# How to give Claude apps gateway pods Google credentials on GKE

Claude apps gateway signs in Claude Code users and forwards their model requests to Google Cloud's Agent Platform. On Google Kubernetes Engine (GKE), its pods get credentials through Workload Identity, which binds a Google service account to a Kubernetes service account. These steps come from a working example for customer-managed infrastructure, not a supported production deployment.

**1. Place the cluster.** It has to sit on the VPC that holds the gateway's Cloud SQL instance, or pods can't reach the database's private IP. Peering another VPC to it is not enough: Cloud SQL private IP is already a peered network, and peering is non-transitive. For a new cluster, add `--network="$VPC" --subnetwork=cc-gateway-subnet` to `gcloud container clusters create`.

**2. Turn on Workload Identity.** The second command is for existing node pools on a Standard cluster; Autopilot enables `GKE_METADATA` by default.

```bash
gcloud container clusters update <cluster> --region="$REGION" \
  --workload-pool="${PROJECT_ID}.svc.id.goog"
gcloud container node-pools update <pool> --cluster=<cluster> \
  --region="$REGION" --workload-metadata=GKE_METADATA
```

**3. Bind the two accounts.**

```bash
kubectl create namespace claude-gateway
kubectl create serviceaccount gateway -n claude-gateway

gcloud iam service-accounts add-iam-policy-binding \
  "claude-gateway@${PROJECT_ID}.iam.gserviceaccount.com" \
  --role roles/iam.workloadIdentityUser \
  --member "serviceAccount:${PROJECT_ID}.svc.id.goog[claude-gateway/gateway]"

kubectl annotate serviceaccount gateway -n claude-gateway \
  iam.gke.io/gcp-service-account="claude-gateway@${PROJECT_ID}.iam.gserviceaccount.com"
```

**4. Leave the metadata server reachable.** Pods fetch their credentials from `169.254.169.254`, so no egress NetworkPolicy may block that address on this cluster. At boot the gateway warns that the metadata endpoint is reachable and suggests such a policy. With Workload Identity in use, the warning is expected, since the pod depends on the endpoint.